**Q: My Big Cartel store feels awkward on phones. Anything for that in Claude?**

The BigCartel Sales & CRO Skills - Automations.app plugin in the Claude marketplace has a skill for this, named `improve-big-cartel-mobile-navigation`. Its listing says the skill makes a Big Cartel storefront easier to shop on mobile, and it names three ways of doing so. The first is clearer home and category paths. The second is accessible product cards. The third is nonblocking calls to action, meaning prompts for a shopper to act that don't get in the way of browsing. It is one of the plugin's 10 skills.